A small studio shipping a note-taking app keeps a spreadsheet of its dependencies and their licenses. The app calls Claude through the Python SDK, and the build scripts use the `ant` CLI. While upgrading both for Claude API version `2026-10-21`, a developer notices that the rows marked MIT may be out of date.

They are. The Claude SDKs and the `ant` CLI move to the Apache License, Version 2.0, beginning with the first versions that use `2026-10-21`. For this studio, that means version 2.0.0 of the `anthropic` Python package and version 2.0.0 of `ant`. Versions released before those stay under the MIT License.

The license switch asks for no code changes. The developer only edits the two spreadsheet rows to read Apache 2.0 once the upgraded versions are in use.